After a long afternoon of rehearsing her thesis defense aloud with Claude, doctoral student Noor asks another question and hears nothing back.

When Claude goes silent in voice mode, the beta feature for spoken conversations available on all plans, there are three things to try. Noor should check whether she has hit her usage limits, because voice conversations count toward the regular limits of her subscription plan. She can also leave voice mode and enter it again. On the web or Claude Desktop, that means clicking "Stop" in the lower right corner of the chat window and then tapping the sound wave symbol. Switching between voice and text keeps the earlier context. She should also confirm that her internet connection is stable.